**I manage a small medical practice. If I fill in the form on Curative's website, where would their agent's proposed rates come from?**

According to Anthropic's November 10, 2026 article on the health insurer, Curative's contracting agent, Gwen, researches the practice and replies with proposed rates. It bases them on two inputs: a purchased claims data set and the price-transparency files that payers are now required to publish. Gwen also shows providers this market rate data to help with negotiations.

Filling in the form makes you an inbound lead. Outbound deals, where Gwen makes the first contact, take more persistence because practices are busy. Some providers reply only after the fourteenth email and the ninth fax.